An access token returned by your authorization server must never be sent back to that same server, and Claude Tag's federated agent access enforces this. Suppose the token endpoint is on `auth.example.com`, the connection allows the wildcard `*.example.com`, and no allowed API paths are listed. Every request using the connection then fails until an admin fixes the settings. Claude reports HTTP 403 and the reason "request blocked: this credential's allowed hosts include its own token endpoint; an admin must remove the token endpoint's host from the allowed hosts".